Samir is building an internal command-line tool for his game studio's operations team. One command will replace a tunnel's credential, and he is deciding which request headers to hard-code and which to offer as flags.

For the Claude API's Rotate Tunnel Token endpoint, `POST /v1/tunnels/{tunnel_id}/rotate_token`, which issues a fresh connector token for a tunnel, the split is as follows. The `anthropic-beta` header has to carry `mcp-tunnels-2026-06-22`, because the Tunnels API is in research preview and requires it. Two further headers are optional strings: `anthropic-version` and `anthropic-workspace-id`.

Samir hard-codes `anthropic-beta: mcp-tunnels-2026-06-22`, sends `anthropic-version: 2026-10-21` by default, and adds a flag that sets `anthropic-workspace-id` only when a teammate supplies one. He notes in the tool's help text that the Tunnels API may change without a deprecation period.